**The cache file that can't be saved**

Samuel, an IT generalist at a logistics startup, wrote a script that fetches tokens for Claude Desktop on 3P and saves the latest one to `token-cache.json`. Run from his project folder, it works. Run by the app, it fails to write the file.

The script is a credential helper, the executable set in `inferenceCredentialHelper` that prints the inference token, and the problem is the relative path. A relative path resolves against the helper's working directory, which can be a system folder that users can't write to, such as `/` on macOS and Linux or `System32` on Windows. On Samuel's Mac, the bare file name can end up meaning `/token-cache.json`.

A helper should use the full path of each file that it reads or writes. Samuel replaces the bare name with a full path to a location that the user can write to.